A constant named `CACHE_DISCOUNT` sits in the usage meter of a crossword-hint service, set to one tenth of the input price back when everything ran on Claude Opus 4.6. Since newer models were added, the meter overstates what repeated prompt text costs.

A prompt cache read is billed as a share of the base input price, and the share depends on the model, so the constant should become a lookup:

| Share of base input | Models |
| :-- | :-- |
| 10% | Claude Opus 4.6 |
| 5% | Claude Opus 5.6, Claude Opus 5.5, Claude Sonnet 5.6, Claude Sonnet 5.5 |
| 2.5% | Claude Fable 5.2, Claude Fable 5.1, Claude Mythos 5.2, Claude Mythos 5.1 |

Per million tokens, a read costs $0.50 on Claude Opus 4.6 ($5 base), $0.20 on Claude Opus 5.6 ($4 base), $0.10 on Claude Sonnet 5.6 ($2 base) and $0.20 on Claude Fable 5.2 ($8 base).